**Q: What buyer roles does the Common Room plugin use to sort contacts, and how many are there?**

There are five. The Contact Signals Interpretation Guide, a reference file for the contact-research skill in the partner-built Common Room plugin, lists them under the heading Spark Persona Classification: Champion, Economic Buyer, Technical Evaluator, End User and Gatekeeper. Spark is one of the two research sources, along with RoomieAI, that the plugin's README names as part of the Common Room data behind its outputs. Each persona has a short definition in the guide. For example, an Economic Buyer holds budget authority, and a Gatekeeper controls access.